`aws iam enable-outbound-web-identity-federation` is the AWS CLI command that turns on outbound identity federation in an AWS account. A company applying to be an Enterprise Frontier Safeguards (EFS) platform on Amazon Bedrock runs it first, before starting the application. The setting lets AWS confirm to Anthropic that the account belongs to the applicant.

```bash
aws iam enable-outbound-web-identity-federation
```